**Can my lead agent broadcast one message like "here's the change, do your thing" to both its reviewer and its test writer? Using Claude Managed Agents.**

Give them separate briefs. Subagents in a multiagent session (beta) see none of the lead's conversation, so each task must be self-contained, and the two jobs need different inputs:

- The concurrency reviewer gets the changed file paths and the invariants that must hold.
- The test writer gets the module path, the behavior to pin down and the test command.

State these needs in each specialist's `description`, which the lead reads when choosing whom to spawn. The test writer's can say "Give it the module path, the behavior to pin down, and the test command". The lead's `system` prompt should also say what to send to whom.